**Question:** My tech lead wants a ticket to "tune adaptive thinking." Nobody has complained about Claude's answers. What would justify the work?

**Answer:** Evidence from your own tests would. Adaptive thinking means Claude determines how much to reason on each request, and by default it thinks as much as the request and the model's default effort call for. Keep that default until testing shows too much or too little thinking.

Three patterns are reasons to adjust:

- Simple requests come back with long reasoning that they didn't need.
- A request that called for care gets a quick, shallow reply.
- Within one conversation, only some of the turns are hard.

A fourth case is a model that answers without thinking unless asked.